A team running a hotel booking assistant in Java hears that some conversations feel slow. Their observability dashboard shows database calls and payment calls, but the requests to Claude are invisible. One engineer has started wrapping every call in a hand-written timer that logs start and end times.

The Anthropic Java SDK can report its requests through OpenTelemetry. The condition is that the application registers an OpenTelemetry tracer provider. Once one is registered, the SDK emits a span, the trace record of one operation, for each request that it sends.

For the booking team, the work has two parts: register a tracer provider in the application, then send the resulting spans to the observability platform they already use. The guide titled "Set up OpenTelemetry with the Anthropic SDK" covers how to get the spans to that platform.